`claude plugin update`, like **Update now** in `/plugin`, installs a missing declared dependency when it updates the dependent plugin, on Claude Code v2.1.319 or later. It doesn't do so if non-essential traffic is turned off. For example:

```bash
claude plugin update backend-standard
```

Dependencies with a `command` source still aren't installed this way, and a dependency's `headersHelper` still isn't run.